**One model, two names: how Claude Fable 5 and Claude Mythos 5 are described**

Claude Mythos 5 and Claude Fable 5 are the same model, with matching specifications and pricing. The Mythos name marks an offering for defensive cybersecurity work, open only to organizations verified through Anthropic's verification programs, such as the Cyber Verification Program. A developer who wants to understand this offering can separate three questions, and each has its own reference.

The first question concerns safety. A single system card covers both Claude Fable 5 and Claude Mythos 5, and it reports the safety evaluations and deployment decisions for the pair. Its address carries both names: https://www.anthropic.com/claude-fable-5-mythos-5-system-card.

The second question concerns naming. A model ID is the string that identifies a model on a platform. Claude Mythos 5 is `claude-mythos-5` on the Claude API, on Microsoft Foundry, and on Claude Models on Google Cloud, both Google managed and Anthropic managed. Amazon Bedrock uses `anthropic.claude-mythos-5`. The general rules for model IDs, aliases and pinned snapshots are explained on the Claude Platform page "Model IDs and versioning", at https://platform.claude.com/docs/en/about-claude/models/model-ids-and-versions.

The third question concerns time. Claude Mythos 5 was released on June 9, 2026, its status is active with verification required, and its retirement comes no sooner than June 9, 2027. That date is an earliest bound and not a scheduled shutdown. Every Claude model has its lifecycle status and retirement commitments listed on the "Model deprecations" page, at https://platform.claude.com/docs/en/about-claude/model-deprecations.